Not every feature matters equally to buyers, so a competitor comparison should be weighted by what target customers care about instead of by how many features each product has, and each capability area should carry its "why it matters." Features also come in degrees, which makes "How well does it do X?" a better question than "Has feature X." Ratings should draw on hands-on product experience, reviews and customer feedback, with marketing claims alone being insufficient. These tips come from the competitive-brief skill in Anthropic's product-management plugin.